Inviting the same person twice to a Claude Enterprise organization doesn't produce a second invite while the first is still pending, and inviting a current member fails too. An onboarding script should expect a 400 error that identifies the existing invite or member. This is how the Admin API's create-invite call, `POST /v1/organizations/invites`, handles an email address that is already taken.